After a client meeting, a recruitment consultant has a page of notes, a deal that has moved forward, and no idea how to phrase these chores for an AI assistant.

The example prompts in the listing for the Pipedrive connector for Claude show the style, which is plain sentences. To log the meeting: "Create a follow up activity for next Monday and add today's meeting notes to the deal." To advance a deal through the pipeline: "Move the Acme deal to the Proposal Sent stage and schedule a follow up for Friday." To spot neglected work: "Show me all open deals over €10,000 that haven't been updated in the last two weeks." Two more examples cover people: "Find all contacts at Acme and show me our recent interactions" and "Create a new contact for Sarah Lee at TechCorp and link it to the existing organisation."